**From quality finding to first shipment: a sequence**

The supplier-quote-request skill of the Claude for Manufacturing plugin sets out what lies between a quality finding and parts arriving from an alternate supplier.

**At the finding.** The skill's whole argument for starting a sourcing action at this point is that the clock is long and has just started.

**While the request is written.** Claude gathers the quality clauses, meaning the requirements a supplier must meet to be allowed to ship the part. If the clause set captured during `onboarding`, the plugin's setup skill, is unavailable, Claude lists the clauses on the current part record and marks the entire set as unverified. It is told not to build a plausible standard list from typical plant requirements, because a confidently wrong list is worse than an admitted gap: the buyer will not re-check it. Claude also states the expected requalification path with the candidate list, so that no one takes an alternate to be available next month.

**During qualification, weeks to months.** An alternate cannot simply start shipping. It is qualified through sample parts, first article inspection, often a full PPAP (the automotive production-part approval package) and sometimes a site audit.

**At the first production part.** A first article inspection clause requires a full dimensional report on that part before the supplier runs the balance.

**As material and lots are supplied.** A material certification clause requires mill certs traceable to the heat or lot. A certificate of conformance clause requires the supplier to ship with a signed statement of conformance per lot.